**Q: Claude put an emoji on my Slack message and then nothing. In my DM it just says "is thinking…". I guess my request got lost and I should resend it?**

Probably not. In Claude Tag, a reaction on your message or a working indicator under the thread, which appears as an "is thinking…" line in a DM, usually means Claude is still working on the task. It doesn't normally mean the message was dropped. To find out, send `@Claude !status` in the same thread, which reports whether Claude is still working and for how long without interrupting it. Hold off on `@Claude !restart`: it abandons the work in progress and is a last resort.